Code intelligence connects Claude Code to a language server, which provides symbol-level navigation and diagnostics such as live type errors. With it, Claude can jump to a symbol's definition instead of reading the whole file. It is a good fit for typed languages and for large codebases where grep is slow or imprecise. You add it by installing a code intelligence plugin for your language.